A physician reviewer is looking at two cases side by side. In one, a criterion the coverage policy requires has not been met. In the other, the submitted notes are too thin to show it either way. She wonders whether the AI tool treats them differently.

In the Prior Authorization Review Skill of Anthropic's anthropics/healthcare repository, the rules in `references/rubric.md` rate required criteria as MET, NOT_MET or INSUFFICIENT. Under the default Lenient Mode, both of her cases get PENDING, and what differs is the request. Criteria rated NOT_MET lead to a request for additional clinical documentation. Criteria rated INSUFFICIENT lead to a request for the specific missing documentation. Lenient Mode pends both because its goal is to ask for more information instead of denying. She reviews and confirms the draft before it becomes a final decision.